**Q: Help, I think my Claude API key was visible during a screen share. What do I click right now?**

Open the API keys page in the Claude Console (`platform.claude.com/keys/api-keys`) and stop that Developer API key. A suspected leak is reason enough. The page offers two actions:

- **Disable** turns the key off, and **Re-enable** can turn it back on later.
- **Delete** is permanent and can't be undone.

Disable has one catch. Re-enable doesn't work while **Allow creating new API keys** is turned off. That setting is on the Console's Security page, where an organization admin controls key creation for the whole organization. If your admin has switched it off, a disabled key stays off until the setting is turned back on.